The Skills namespaces of the Claude SDKs, commonly written `client.skills` (non-beta) and `client.beta.skills` (beta), give access to the Claude API's Skills API for managing Agent Skills. Several languages spell them in their own style:

```text
C#, Go:      client.Skills      client.Beta.Skills
Java, Rust:  client.skills()    client.beta().skills()
PHP:         $client->skills    $client->beta->skills
```

The first spelling on each line is the one to call when migrating off the `skills-2025-10-02` beta header. C# and Go capitalize the names, Java and Rust use method calls with parentheses, and PHP uses the arrow operator.